Suppose one Claude artifact needs a public link, but the Team or Enterprise organization keeps External sharing (link sharing with anyone) turned off. An Owner can make an exception for that one item. First the artifact has to be shared with the organization or with invited people; otherwise it won't be listed. The Owner then opens Organization settings > Artifacts, locates it under Published artifacts, and uses its menu. The option to pick, and then pick again as confirmation, is "Allow external sharing."